Six posts published between Jul 8 and Jul 25, two still queued through Jul 29, and a content gap starting Jul 30: that is the report an HVAC owner gets when he returns three weeks after his first planning session. The figures come from opening the calendar that already exists, which happens before anything else and replaces building a new one. The company, Okonkwo Mechanical, is made up, and the scene is Run 2 of the worked example for the social-content-engine skill in Anthropic's small-business plugin.